`prompts/00-feasibility.md` is the prompt that the `code-migration` skill, part of the Claude Code Migration Kit, routes Claude to when no migration artifacts exist yet, meaning that the `migration/` directory is absent. Claude is told to produce the report, deliver the verdict and stop. The skill says not to begin Step 1 (creating the map and the rules) in the same session, even if the verdict is "migrate now", because the human kicks off each phase.